An in-house employment lawyer opened an inquiry into a workplace complaint two weeks ago, and material keeps arriving: a folder of documents on Monday, her notes from a witness meeting on Wednesday, and a few of her own observations along the way. She wants all of it recorded in the same running record for that inquiry.

The skill for this is `/employment-legal:investigation-add`. It belongs to the Employment Counsel plugin, named employment-legal, in Anthropic's GitHub repository anthropics/claude-for-legal. Its job is to add data to an open investigation log, and that data can be documents, interview notes or observations. She names the matter and supplies the material:

```
/employment-legal:investigation-add [matter name]
[paste interview notes]
```

As with everything the plugin produces, the result is a draft for attorney review and not a legal conclusion.